**`include_deleted=true`**

`include_deleted=true` retrieves servers that have the `deleted` status from the API of the Model Context Protocol (MCP) Registry, which is currently in preview. A server gets that status when its publisher unpublishes it with the `mcp-publisher status` command. From then on the default API listings hide the server, yet it is still stored and can be fetched this way:

```
include_deleted=true
```